**Memory stores on self-hosted environments**

Memory stores, the text collections that persist across Claude Managed Agents sessions, can be attached to sessions running on a self-hosted environment, and they are the only resource type such sessions accept. The SDK worker for Python, TypeScript and Go downloads each store to its `mount_path` and syncs changes back on an interval. The `ant beta:worker` CLI worker does not mount memory stores. On Claude Platform on AWS, memory stores for self-hosted environments are not available.